Two colleagues at a design studio want to drive the same workspace agents. One works in Claude Desktop and the other only uses claude.ai in a browser. Their developer wonders whether that means building and maintaining two separate servers with two sets of tools.

It does not. The Managed Agents MCP server (TypeScript) quickstart, in `managed-agents/mcp-server-typescript` of anthropics/claude-quickstarts, has two entrypoints that share one tool set. `src/server.ts` speaks MCP over stdio and serves Claude Desktop and Claude Code. `src/server-http.ts` uses Streamable HTTP and serves a claude.ai custom connector. The handlers are the same and only the transport differs.

The developer starts each entrypoint with its own command:

```
bun run stdio   # Claude Desktop, Claude Code
bun run http    # claude.ai
```